Before his father adds a family history tool to Claude, a freelance web developer wants to know which outside address it talks to, because he likes to understand what he is helping a relative set up. He checks the "What's included" part of the marketplace page for AncestralFire, a plugin for genealogy and family history with Claude. It lists a connector named Ancestralfire, and the entry states the address plainly: it connects to `mcp.ancestral-fire.com`. The page also lists a second item, a component named ancestralfire in lowercase, which covers questions about the user's own family. When his father sets the plugin up, he will press Add and then Connect before opening a new chat.